**Matching a Claude citation to the right document**

*With five documents in one Claude API request, how do I know which one a given citation refers to?*

Each citation includes a document index that identifies its source. The index is 0-indexed against the list of all documents in your original request, so with five documents the values run from 0 for the first to 4 for the last. The count covers every document content block in the request and spans all messages; it doesn't restart with each message. Keep your own list of the documents in request order, and the index from the citations feature looks up the matching entry.